**`and` or `or` when combining the two refusal fields?**

*Managed Agents idle event. I require both fields to say refusal before flagging a turn. Too strict?*

Yes. The condition is an OR. On the `session.status_idle` event, which Managed Agents sends when a refused turn ends, treat the turn as refused if `stop_details.type` is `"refusal"` or `stop_reason.type` is `"refusal"`. Requiring both would miss refused turns that report `"end_turn"` as their stop reason, and those whose `stop_details` is `null`.

In Python, with the event parsed into a dict:

```python
def was_refused(event: dict) -> bool:
    details = event.get("stop_details") or {}
    reason = event.get("stop_reason") or {}
    return details.get("type") == "refusal" or reason.get("type") == "refusal"
```

Streaming refusals for Managed Agents are in beta on the Claude API and Claude Platform on AWS.